The `CLAUDE.md` file of the IP Counsel Plugin (`ip-legal`) in Anthropic's claude-for-legal repository is a practice profile written in plain English. The plugin's first-run cold-start interview saves what it learns there, at this path:

```
~/.claude/plugins/config/claude-for-legal/ip-legal/CLAUDE.md
```

Every other skill in the plugin reads this document before doing anything. It records the user's own enforcement posture, portfolio and approval matrix instead of a generic one, and users change it by editing the document, not a config file.